**We're new to this and wondering how onboarding goes. Is there any help getting a team started on Claude for Financial Advisors, and how would we find out whether our software connects?**

Claude for Financial Advisors includes a guided setup intended to get an advisory firm's team up and running. The Anthropic product connects Claude to the tools a firm already runs on, and Anthropic's on-demand webinar "Inside Claude for Financial Advisors" addresses both of your questions. It covers which of a firm's tools connect today and how the guided setup works, as part of a wider walkthrough of the product and how a firm gets started.